**We wrapped our Claude Managed Agents stream in try/except and retry on exceptions (Python SDK). Is that enough to make it reliable?**

No, that covers only one of two failure modes. An event stream from `client.beta.sessions.events.stream()` can raise an error, but it can also end with no error at all before the agent's turn is over. In that case your `except` block never runs, the `for` loop simply finishes, and your code would treat an unfinished turn as complete.

Base the decision on what you read from the stream. Keep reconnecting until you have seen the status event that ends the turn: `session.status_idle` with a `stop_reason.type` other than `requires_action`, or `session.status_terminated`. If the stream closed without delivering one of those, open it again, whether or not an exception was raised.